**Bundles that Claude Tag manages are missing from API listings**

Listing Bundles with the Claude Tag API (beta, available only to Claude Enterprise organizations) leaves out the ones that Claude Tag manages. A search through every listed Bundle's domain entries can therefore miss the entry that blocks a credential's host. Continue the search in claude.ai, and turn to the Anthropic account team when that also shows nothing. This order of checks applies when a credential request has failed with status `400` and code `credential_host_restricted`.